**The `thread` request field**

`thread` is the single request field that message threads (beta) add to the Claude Messages API. It goes in the body of an ordinary `POST /v1/messages` call, and the response is the usual message. Setting it lets the API hold the conversation on the server for a short time, after which later requests send only their new messages, not the whole conversation. Every request of the thread also needs the beta header `message-threads-2026-08-12`. The first request starts the thread with:

```json
"thread": {"type": "create"}
```